A freelancer is setting up the same subtitle-timing agent for three clients: one on Claude Platform directly, one on AWS and one on Google Cloud. Her laptop has a command-line tool installed long ago.

File-based setup for Claude Managed Agents expects `ant` 2.18.0 or newer, so she checks `ant --version` and upgrades if needed. Authentication then differs by platform:

- Directly, she uses `ant auth login`.
- On Claude Platform on AWS, setting `AWS_REGION` and `ANTHROPIC_AWS_WORKSPACE_ID` replaces `ant auth login`.
- On Claude Models on Google Cloud (Anthropic managed), she uses the latest `ant` with that platform's own setup in place of `ant auth login`.

If `ant` cannot be installed, or a client declines it, the SDK is the fallback. That is a script labeled `# ONE-TIME SETUP - run once, save the IDs`, which calls `environments.create()` and then `agents.create()`. On AWS or Google Cloud it uses that platform's client.